**Q: Can I test an MCP OAuth credential in a Claude Managed Agents vault without waiting for the next scheduled run to fail? I believe the `ant` CLI has a command for it.**

It does, and you can run it at any time. The Sentry triage quickstart in anthropics/claude-quickstarts shows it for checking the health of its `mcp_oauth` credential:

```bash
ant beta:vaults:credentials mcp-oauth-validate \
  --vault-id <vault-id> --credential-id <credential-id>
# status: valid | invalid | unknown, with the failing refresh or MCP step
```

The status is one of `valid`, `invalid` or `unknown`, and the output includes the refresh or MCP step that failed. In that quickstart, the vault ID is in `claude-lock.json` under `./vaults/sentry-triage.yaml`, and `ant beta:vaults:credentials list --vault-id <vault-id>` gives you the credential ID.